**Setting search order, confidence, tone and off-limits systems**

A team building an internal question-answering agent may want it to search certain spaces and repos before others, to say "I'm not sure" at a chosen threshold, to write in a particular tone and to stay out of some systems. In Claude Cowork, you state these preferences to Claude in conversation, which takes a few minutes, and they are layered into the `/ask-the-company` skill you are building.